# Decision guide: planning around the MCP Tasks extension

These three decisions come up when a team adopts tasks in the Model Context Protocol (MCP), where a task is a handle that is polled for a result that arrives later.

**Which document should the implementation follow?** Use SEP-2663 to understand the reasoning. It is an Extensions Track proposal, created on 2026-04-27 by Luca Chang and Caitie McCaffrey on behalf of the Agents Working Group. Its status is Final, and it is preserved as a record of the design at the time of acceptance. For binding requirements, go to the current MCP specification and its changelog, because anything that changed after finalization is absent from the proposal.

**Should the team expect tasks to stay an extension?** Plan for evolution first and promotion later. SEP-2663 chose the extension route so that real-world implementation feedback can reshape the feature independently of the core specification's release schedule. It expects tasks to become a foundational building block of MCP and to be supported in future protocol versions. Promotion into the core protocol is intended once two conditions hold: the extension has stabilized, and it has achieved broad adoption.

**Can the client be the side that hosts a task?** Under SEP-2663, it cannot for elicitation or sampling. Client-hosted tasks of that kind had been permitted by SEP-1686, but they depend on the server polling the client. SEP-2260 invalidates every server-to-client request that is unsolicited, and that polling falls in this category by definition. A design that relies on client-hosted elicitation or sampling tasks needs to be reworked.